The CourtListener plugin for Claude lists 14 tools in the Claude marketplace. Seven of them are for search and data retrieval on the Free Law Project's legal research platform:

- `search`
- `get_endpoint_schema`
- `call_endpoint`
- `get_endpoint_item`
- `get_choices`
- `get_counts`
- `get_more_results`

The other seven tools on the CourtListener list deal with citations and with alerts.